The side panel in a screenwriting app is meant to show the structural advice that a stronger model gives the drafting model. It stays empty, because the front end builds every block by appending incremental chunks and no chunks ever come for this one.

With the advisor tool on the Claude Messages API (beta, header `advisor-tool-2026-03-01`), the executor model streams normally but the advisor model's answer does not. Once the advisor call completes, events come in this order:

1. A single `content_block_start` event delivers the `advisor_tool_result` block fully formed, with no deltas.
2. Executor output resumes streaming.
3. A `message_delta` event follows, carrying an updated `usage.iterations` array that reflects the advisor's token counts.

The fix is to read the result block directly from `content_block_start`. Any token counter in the panel should take the advisor's numbers from the `message_delta` event.